**Seeing a parent's security setting changes from one organization**

A team working inside one organization may want to know when its parent organization alters a security setting, or who signed in and out. That information became readable in the Activity Feed through a Compliance API key restricted to the team's organization, starting December 8, 2026. Because parent organizations received the change in a gradual rollout, not every such key showed these activities on day one. Parent-level keys saw no difference in their results.